An esports league labels each agent-written tournament rulebook with the reviewer's last comments. After one run used up its review rounds, the comments described a gap that the final file no longer had.

That can happen with outcomes in Claude Managed Agents (beta), where a grader scores each iteration against a rubric up to `max_iterations` (default 3, max 20). When `span.outcome_evaluation_end` reports `result: "max_iterations_reached"`, no further grader cycles run, but the agent has not necessarily stopped. It may run one final revision before the session goes `idle`, and that revision is never graded.

Two changes follow. The league should wait for the session to reach `idle` before collecting the rulebook. It should also mark the last `explanation` as describing the last graded draft, since the delivered file may be a later, ungraded revision.